An energy-trading analytics desk assumes each analyst message starts the agent afresh. While a backtest keeps running, analysts send follow-up questions, and the desk's usage planning treats each as a new turn with reset allowances.

That planning is wrong for Claude Managed Agents sessions with async tools (beta, header `managed-agents-2026-04-01`). A turn there isn't tied to one message. It continues until no script is open, unless a stop ends it sooner. The backtest is an open script, one the agent started that hasn't ended, so every message the agent reads in the meantime extends the current turn.

Consequently the limits that apply to a turn keep accumulating across all those questions. The desk should count five follow-ups sent during one backtest as part of a single turn.